The Microsoft 365 plugin in the Claude Marketplace gives access to four Microsoft services directly in Claude: SharePoint, OneDrive, Outlook and Teams. Like other plugins in the marketplace, it connects a team's apps, data and tools to Claude. The marketplace lists it among its "Most popular" plugins, the ones it says teams reach for first.